**First time writing a federation rule. Where does my Okta app's Client ID go? I can't find a `client_id` field in the example.**

Put it in `match.subject_prefix`. Okta sets the token's `sub` claim to the service app's Client ID, and an Anthropic federation rule for Claude API Workload Identity Federation matches on that claim:

```json
{
  "name": "okta-pipeline",
  "issuer_id": "fdis_...",
  "match": {
    "subject_prefix": "0oa1b2c3d4e5f6g7h8i9",
    "audience": "https://api.anthropic.com"
  },
  "target": { "type": "service_account", "service_account_id": "svac_..." },
  "workspace_id": "wrkspc_...",
  "oauth_scope": "workspace:developer",
  "token_lifetime_seconds": 600
}
```

Replace `0oa1b2c3d4e5f6g7h8i9` with your own Client ID, and fill in the IDs of your federation issuer, service account and workspace. This example rule targets a service account, uses the `workspace:developer` OAuth scope and sets a token lifetime of 600 seconds.